To show what a finished contract review looks like, Anthropic provides a sample in which a 12-person consulting firm asks for a check of a software vendor's subscription agreement before signing it. The agreement is invented for illustration, and the sample presents both the firm's request and the resulting review. It belongs to the contract-review skill of the Small Business plugin and sits in the anthropics/knowledge-work-plugins repository on GitHub at `small-business/skills/contract-review/reference/examples/flagged-summary-saas.md`.